Break reminders and quiet hours are two settings that Claude users can set, and both are optional. The Claude changelog announced them on July 9, 2026, in the same entry as Reflect, the beta monthly recap of how a person uses Claude. That entry is listed for individual accounts.